# Code review: a scheduled script that polls events with mcpdo

A script runs without a terminal and uses `mcpdo`, the experimental connection client from `@modelcontextprotocol/inspector`, against a server that supports the Events extension:

```bash
mcpdo connect my-server --era modern
mcpdo events/poll deploy.completed @my-server
```

**A zero exit from `connect` is not proof of a finished connection.** If a browser sign-in is needed, neither stdin nor stderr is a TTY, and `MCP_AUTO_OPEN_ENABLED` is not forced on, `connect` returns `0` at once with `pendingAuth: true` and an `authUrl`. The script should pass that URL to the person signing in and avoid reconnecting. After they sign in, `connections/list` shows `pendingAuthSignedIn`, and the next real command completes the connection.

**`@my-server` is misplaced.** The `@name` shorthand has to precede the subcommand. The global flags (`--format`, `--plain`, `--connection` / `--conn`, `--catalog` / `--config`, `--stored-auth-only`) are more flexible: either side of the subcommand works, provided they come before any `--`.

**The output format is for people.** `--format text` is the default. Scripts should request `--format json`, which prints the pretty-printed payload directly, with no `{ result }` wrapper to unwrap.

**No cursor is kept.** `events/poll` makes a single poll, and without `--cursor` it begins from now. The script should save the printed `cursor` and send it back on the following run.

**Failures are unread.** On error, `mcpdo` writes a single-line JSON envelope to stderr, using the same exit codes and `code` names as `mcp-inspector --cli`, so handling written for that CLI carries over.

The revised poll:

```bash
mcpdo @my-server events/poll deploy.completed --cursor cur_3 --format json
```